**Q:** My understanding is that the Java client has a single set of message types, and "beta" is merely a different method chain. So I can reuse my `Message` and `StopReason` handling on beta calls unchanged, right?

**A:** That understanding is wrong. The Claude API Java SDK ties each client path to its own package of types:

| Client path | Types it uses |
|---|---|
| `client.messages()` | `com.anthropic.models.messages.*` |
| `client.beta().messages()` | `com.anthropic.models.beta.messages.*` |

`Message` and `StopReason` belong to the first package, so they go with `client.messages()`. On the beta path you work with `BetaMessage` and `BetaStopReason` from the second package. Decide which path a request calls, then take its imports from the matching row.